`international-expansion` is a reference skill in the employment-legal plugin of Anthropic's claude-for-legal repository. It holds the detailed material for expanding into a new country: the EOR (employer of record) vs. entity framework, the cross-functional questions, briefing templates, and the schema for the expansion tracker. The `expansion-kickoff` skill, which starts an expansion project, points to it for these details and says to load it before doing substantive work.